# How to study reasoning and evaluation patterns with the Claude Cookbook

This sequence uses six recipes from platform.claude.com/cookbook. The order is a suggestion that moves from simple arrangements of model calls to a full application and a way to test tools.

**Step 1: Learn the simplest multi-model patterns.** A multi-LLM workflow arranges several calls to large language models. "Basic workflows" (December 2024) presents three simple patterns, and the bargain is explicit: you spend extra cost or latency to gain performance.

**Step 2: Add a feedback loop.** In "Evaluator optimizer," also from December 2024, one LLM generates output and a second LLM evaluates it, with the evaluation fed back in a loop.

**Step 3: Make reasoning visible.** "Extended thinking" (February 2025) uses Claude's extended thinking feature for transparent step-by-step reasoning and covers budget management.

**Step 4: Bring in tools.** Its companion from the same month, "Extended thinking with tool use," combines thinking with tools so that reasoning stays transparent across multi-step workflows.

**Step 5: Study a multi-stage application.** "Knowledge graph construction with Claude" (March 2026) starts from unstructured text and builds a knowledge graph, a network of entities and their relations. Claude performs entity extraction, relation mining, deduplication, and multi-hop graph querying, where a question is answered by following more than one link.

**Step 6: Test the tools.** "Tool evaluation" (September 2025) reads evaluation task files and runs agent evaluations on tools independently and in parallel.

Steps 2 and 6 both involve evaluation but differ in target. The evaluator optimizer judges generated output within a workflow, and the tool evaluation recipe assesses tools.